**Why per-team token rows can add up to more than the organization used**

Suppose a report of token usage by team sums to more than the whole organization consumed. This is expected in the beta Claude API endpoint `GET /v1/organizations/analytics/usage`, which organizations with HIPAA readiness enabled cannot use. Someone in two teams is counted in full under both, not split between them. That rule, called any-membership semantics, applies when rows are grouped by `rbac_group_id`, the RBAC group dimension. For an accurate organization-wide figure, repeat the request and drop `group_by[]`:

```bash
curl -G https://api.anthropic.com/v1/organizations/analytics/usage \
    -H 'anthropic-version: 2026-10-21' \
    -H 'anthropic-beta: analytics-usage-cost-2026-08-24' \
    -H "Authorization: Bearer $ANTHROPIC_API_KEY" \
    -d 'starting_at=2026-09-01T00:00:00Z'
```